**A lost laptop in a SCIM-provisioned Claude Enterprise organization**

An employee loses a laptop, and the organization's identity provider manages membership through SCIM, so removing the member with the Admin API would return 400. Two kinds of request remain available. You can look the person up by email, because reads work under every single sign-on mode. You can also end their sessions, since that action is equally independent of the mode. Sign the person out of the identity provider, or disable their account there, before doing so. The action is called signing a member out everywhere, and it is in beta.